**Am I right that the BigID plugin can make a PIA template even if I have no document to upload?**

Yes. The `bigid-create-assessment-template` skill in the BigID plugin for Claude builds and creates a brand-new BigID PIA custom template, and it has two ways of getting the content. It can work from an uploaded Word, Excel or PDF document, or, if no document is provided, it interviews the user. What it produces is the template itself, which the skill's description defines as "the reusable form definition."